Zoom for Claude, a connector in the Claude marketplace, gives access to recording-specific resources, meaning items that belong to a particular Zoom meeting recording. Its listing names four of them: transcripts, summaries, next steps, and playback links. The listing presents these separately from general meeting assets such as AI summaries, docs, recordings, and whiteboards, which the connector can also retrieve.